The cleanup function exists in a car-rental company's damage-report agent, yet nothing ever calls it. The service is a FastAPI app under uvicorn, and the developer needs a place to attach the function for SIGTERM.

In a Python webhook handler for a Claude Managed Agents (beta) self-hosted worker, `shutdown()` cancels in-flight work tasks and waits for them. It is awaited from the host's shutdown hook. With FastAPI, that is the ASGI lifespan shutdown, meaning the code after `yield` in the lifespan, so `await shutdown()` goes there. uvicorn runs that code on SIGTERM.

Timing needs one more setting. uvicorn lets open requests finish before the hook runs, and Anthropic's sample handler holds its request open while queued work runs. Setting uvicorn's `--timeout-graceful-shutdown` bounds that wait, so `shutdown()` gets its turn.